**Code review: an elapsed-time clock that breaks prompt caching**

A pull request adds an elapsed-time clock to an agent loop running Claude Opus 5.5 on the Claude API. The author describes the logic this way:

```text
before each request:
  remove the previous [elapsed ...s] marker from the conversation
  write the new marker into the system prompt
```

**Comment 1: both lines change the cached prefix.** Our loop sets a cache breakpoint at the end of each request and uses the 5-minute cache lifetime. Under that arrangement, a request reads the previous request's prompt from the cache and writes only the rest. A whole prompt should be written just for the first request and for any request that starts more than 5 minutes after the one before it. That reuse depends on the prefix matching. Anthropic's measured technique protects the match by keeping earlier clocks where they are and never touching the system prompt.

**Comment 2: move the marker.** The clock belongs at the end of the newest `user` message, as whole seconds in the form `[elapsed 252s]`, and it is added ahead of every request, starting with the first.

**Comment 3: handle tool results.** When that message holds tool results, append a blank line and the clock to the text of the last result. For the opening request, use a separate text block after the task.

Suggested logic:

```text
before each request:
  keep all earlier clocks and the system prompt as they are
  first request: add [elapsed Ns] as its own text block after the task
  tool results present: append blank line + [elapsed Ns] to the last tool result's text
```

If we later add helper agents, they should read the same clock as the lead.